The same line fills screen after screen of server logs at a ski resort, where agents draft lift-maintenance checklists. The developer suspects a retry loop, yet sessions are completing normally.

In self-hosted Claude Managed Agents on Kubernetes, a line that starts `environment key is within 30 days of expiry` repeats by design. An environment key is the credential that polling processes, such as the dispatcher, use with the server, and it is valid for 365 days. During a key's last 30 days, the server logs this warning on each request that uses the key.

The fix is to renew before expiry. If the Helm charts created the key, run the server chart's `helm upgrade` and restart the dispatcher with `kubectl -n cma rollout restart deployment/cma-dispatcher`. If the team created the key for its own workers, replace it with the `cma-server-admin` CLI.